Token counts feed a per-customer usage chart in a resume-feedback service. With a move to Azure coming, the developer has set aside a day to write a translation layer for whatever reply shape Azure sends back.

The layer is unnecessary. API responses from Claude in Microsoft Foundry follow the standard Claude API response format, including the `usage` object, so the chart can keep reading the same data. In Python, the client class is what changes:

```python
import os
from anthropic import AnthropicFoundry

client = AnthropicFoundry(
    api_key=os.environ.get("ANTHROPIC_FOUNDRY_API_KEY"),
    resource="example-resource",
)

message = client.messages.create(
    model="claude-sonnet-5-6",
    max_tokens=1024,
    messages=[{"role": "user", "content": "Give three tips for a resume summary."}],
)
print(message.content)
print(message.usage)
```

Here `resource` is the Foundry resource name, and `model` is the deployment name, shown as the default for Claude Sonnet 5.6. Foundry's response headers also carry `request-id` and `apim-request-id` for tracing.